Neither an API key nor an `ant auth login` login can manage an MCP tunnel (the link that lets Anthropic reach MCP servers in a private network), since the API rejects both. What works is a workload identity federation token scoped to `workspace:manage_tunnels` or to `org:admin`. Whichever workspace that token belongs to is the one that owns the tunnel. These rules apply to the `anthropic_beta_tunnel` resource in the Anthropic Terraform provider.